Someone else's text could be posted into a Slack channel with the bot's token if a Claude Managed Agents bridge believed every route it read. All it takes is credentials for the same Anthropic workspace: the holder starts a session on the bridge's agent and picks their own `slack_channel` and `slack_thread_ts`. Since agent IDs are not secret, comparing `session.agent.id` and `session.environment_id` helps only as an initial filter. Anthropic's Slack quickstart therefore treats session `metadata` as an address for the reply and not as proof that the bridge owns the session.